# Worked example: fetching and reading an `anthropic_access` event

An organization with Access Transparency enabled wants to list the occasions on which Anthropic personnel viewed its covered content. Those records are activities of type `anthropic_access` on the Compliance API Activity Feed, selected through the `activity_types[]` filter. This curl request fetches up to 50:

```bash
curl --fail-with-body -sS -G \
  "https://api.anthropic.com/v1/compliance/activities" \
  --data-urlencode "activity_types[]=anthropic_access" \
  --data-urlencode "limit=50" \
  -H "x-api-key: $ANTHROPIC_COMPLIANCE_ACCESS_KEY" \
  -H "anthropic-version: 2026-10-21"
```

The response envelope is the usual one for the feed, with `has_more`, `first_id` and `last_id`. Pagination and date ranges through `created_at.gte` and `created_at.lt` also work as they do for other activity types.

One activity might look like this:

```json
{
  "id": "activity_013b013744txqZtFHLUaRqLr",
  "type": "anthropic_access",
  "created_at": "2026-06-08T17:12:09.812446Z",
  "accessed_at": "2026-06-08T17:12:06.478035Z",
  "organization_id": "org_0910d9133038914eta7i3vt",
  "actor": { "type": "anthropic_actor", "email_address": null },
  "resource_details": { "type": "message", "id": "msg_1234ABCD" },
  "accessor_department": "Safeguards",
  "reason_code": "safety_review",
  "organization_uuid": "5b236db4-3fb4-4bf3-a560-b5e266038a15",
  "transparency_log_leaf_index": 41
}
```

**When.** The view took place at `accessed_at`, about three seconds before Anthropic recorded it at `created_at`. Both are RFC 3339 strings. Events usually show up in the feed soon after being recorded, but visibility can lag.

**Who and why.** The `Safeguards` team looked at the content for `safety_review`. No employee is named: `actor` has this exact value on every event.

**What.** The viewed item was the message `msg_1234ABCD`. Here `resource_details.parent` is omitted, which is expected until resources with parents are supported.

**Where in the log.** The value 41 is a zero-based position in the organization's transparency log (beta), a signed, append-only record of events. It therefore marks the 42nd leaf. Events without a leaf omit the field.